The research agent pattern on Claude Platform combines two Anthropic-provided tools, web search and code execution. Web search finds the sources, and code execution handles analysis and synthesis. In practice Claude looks up data and then writes Python that processes it, arranges it in tables or visualizes it. The pattern suits questions that demand current information and also real computation over that information. A request like "compare this quarter's earnings across the top five cloud providers" is a typical case.